Page2AI, a Claude marketplace plugin that turns a public web page URL into clean Markdown for LLM context, also accepts a query. When a query is passed along with the URL, the plugin returns only the sections of the page that match it rather than the whole converted page.